Amara tested her company's private link to Claude on a single machine with Docker Compose, and now the platform team wants it on Kubernetes. She has a working config file and is looking for where to put it.

Her setup is MCP Tunnels (private beta), and the file configures the MCP Gateway, the Anthropic-provided component that terminates inner TLS, validates IPs and routes requests to MCP servers. The gateway reads YAML, but each deployment method supplies it differently:

- **Docker Compose:** the file is written directly as `config/mcp-gateway.yaml`.
- **Helm:** the same fields go under `gateway.config.*` in the values file.

With Helm, the chart manages `listen_addr`, `tls` and `tunnel_domain`, so Amara doesn't need to set those three. She moves fields such as `routes`, `log_level` and `upstream.allowed_ips` under `gateway.config` in her values file.